Tomasz maintains the request validation for a logistics company's Model Context Protocol (MCP) server. His home-made check turns away any request for a prompt that arrives without template values, and a colleague reports that requests for simple fixed prompts are being refused.

The check demands too much. In MCP specification version 2026-07-28, the parameters of a `prompts/get` request, the method a client uses to get a prompt from the server, are typed as `GetPromptRequestParams`. Only two fields are required: `_meta`, a `RequestMetaObject`, and `name`, the name of the prompt or prompt template. Three fields are optional: `arguments`, `inputResponses` and `requestState`.

```ts
interface GetPromptRequestParams {
  _meta: RequestMetaObject;
  inputResponses?: InputResponses;
  requestState?: string;
  name: string;
  arguments?: { [key: string]: string };
}
```

Tomasz changes the validator to insist on `_meta` and `name` and to accept a request in which `arguments` is absent.